Someone who asks for a spreadsheet or a set of slides wants the instructions followed, the scope respected, and a result of professional grade. Claude Fable 5 delivers those three things on spreadsheets and slides, and equally on documents and financial analysis. Work of this sort is grouped as enterprise workflows, an area where Claude Fable 5 has improved relative to Claude Opus 4.8.